After emptying the list of content that Cowork should export, a systems administrator at a film production company still sees folder locations from colleagues' computers in the logs. He checks the key again, and `otlpContentCapture` is set to `[]`.

Nothing is misconfigured. In Cowork monitoring, which exports OpenTelemetry events on Team and Enterprise plans, content capture chooses content such as prompt text, response text, and tool arguments. Folder paths belong to metadata instead. The `workspace.host_paths` attribute lists the paths of the folders a user connects to a task, and neither content capture setting controls it. Events carry the paths even when the `otlpContentCapture` key is `[]`.

If folder names can be sensitive, the fix belongs on the receiving side: he configures the telemetry backend to filter or redact `workspace.host_paths`.